Two teams share a Claude Platform organization, and only the first team's requests should get the safeguards. The way to divide them is by workspace: each team sends its traffic through its own, and an admin enables the feature in the first team's workspace alone. That workspace must be something other than the Default Workspace, which is unable to use the feature. The split is necessary because the feature, Enterprise Frontier Safeguards (EFS, in beta), applies to all requests and all models inside any workspace that has it on.